Checking an answer about government sales data is possible when the result points back to the document it came from. One Claude marketplace listing for sellers to US state and local government states exactly this about its searches: "Results link to the source document, so every answer can be checked." The statement is the claim of the Civic IQ listing, describing how Civic IQ returns results inside Claude.